**Example wording for a post-close scheduled task in Claude**

*How would I phrase a Claude scheduled task that runs my `/variance-commentary` skill when a new export lands?*

Here is an example set to weekdays at 8:00 AM:

```
If a budget-vs-actuals export was added to the Close folder in SharePoint since 8:00 AM on the previous weekday, run /variance-commentary for cost center 410 and the month it covers, using that export. Make the draft a doc, in the order of commentary-template.docx. Do not send or post anything.
```

Swap the folder and file names for ones Claude can open through your connectors. Use this only if your team doesn't treat the export as sensitive, since scheduled tasks run unwatched; otherwise run the skill yourself after close.